# It works on the laptop but not on the server

Grace's laptop reaches the company's model gateway through a proxy and trusts an internal certificate authority. Claude answers normally there, but on a new Linux development server it can't connect.

In an SSH remote session in Claude Desktop on third-party (3P), version 1.40609.0 or later, the Claude Code engine sends model requests from the host. Claude Desktop passes it the endpoint address, but not the device's proxy settings, CA certificates, or the `AWS_*` and `GOOGLE_*` variables in the user's shell. The host therefore needs its own network route to the inference endpoint and must trust the endpoint's certificate.

Grace has the server set up to trust the certificate, and she sets `HTTPS_PROXY` under `env` in her `~/.claude/settings.json` on the server. A gateway at `localhost` on her laptop isn't an option, because it is refused for remote sessions.